**Get Slack Workspace (Claude Tag, beta Organization API)**

Get Slack Workspace returns one Slack workspace and its Claude Tag settings. The endpoint is part of Anthropic's beta Organization API.

```
GET /v1/organizations/claude_tag/slack_workspaces/{id}
```

By default, `settings` holds what the workspace itself stores, and a setting that is null there is not set on the workspace and is inherited. With `include_inherited=true`, `settings` holds what applies in the workspace once the organization's Slack defaults are taken into account.